**Reversible and irreversible steps in a Claude thinking migration**

An application on the Claude API that leaves extended thinking may be making two changes: a new thinking mode and a new model. The two differ in whether the old thinking configuration stays within reach.

Extended thinking is the older mode. A request sets `thinking.type` to `"enabled"` and gives Claude a fixed allowance through `budget_tokens`. The setting is deprecated and serves earlier models, in situations where adaptive thinking isn't offered. Adaptive thinking replaces the allowance with `thinking.type` `"adaptive"` and an effort level in `output_config.effort`.

| Model after the migration | Can the budget be restored? |
| --- | --- |
| Claude Opus 4.6 | Yes |
| Claude Sonnet 4.6 | Yes |
| Claude 4.7 and later | No |

A team that changes only the thinking mode, while staying on Claude Opus 4.6 or Claude Sonnet 4.6, keeps a way back. The team restores the budget between turns and accepts that the following request will miss the prompt cache. A team that lands on a Claude 4.7 or later model has no rollback of the thinking mode on that model.

The way back has limits of its own. Requests with a restored budget succeed on Claude Opus 4.6 and Claude Sonnet 4.6, yet extended thinking remains deprecated on both. The same `"enabled"` value is rejected by Claude 4.7 and later, so a rolled-back application has to adopt adaptive thinking again when it upgrades to one of those models.